**Message threads (beta): limits on compaction and context editing**

Message threads, in beta on Claude Platform, stop a conversation from being resent while the thread lasts, but they restrict context management. Compaction on demand isn't supported, and neither is most context editing. One form of threshold compaction, which is compaction set off at a token threshold, is accepted on three platforms: the Claude API, Claude Platform on AWS, and Claude in Microsoft Foundry.